**Briefing for a cloud budget owner: Claude Opus 5.6 and Claude Sonnet 5.6 side by side**

Engineering has asked for two models, and the company holds accounts with both Microsoft and AWS. The comparison below shows where the two models match and where they part.

| | Claude Opus 5.6 | Claude Sonnet 5.6 |
|---|---|---|
| Amazon Bedrock endpoint | `bedrock-runtime` only | `bedrock-runtime` only |
| Foundry, Hosted on Anthropic | Available | Available |
| Foundry, Hosted on Azure | Not available | Available |

**On Microsoft Foundry the models differ.** Foundry has two hosting options, Hosted on Anthropic and Hosted on Azure. Claude Sonnet 5.6 can use either. Claude Opus 5.6 leaves no choice, since Hosted on Anthropic is the only way to deploy it there. A plan that puts every Claude model under Hosted on Azure cannot include Claude Opus 5.6.

**On Amazon Bedrock the models match.** Both are limited to the `bedrock-runtime` endpoint, as Claude Fable 5.2 and Claude Mythos 5.2 are. That limit holds unless Anthropic's docs add Mantle for the two 5.6 models. Engineers should consult the `bedrock-runtime` endpoint's page to learn which features are missing there.

**"AWS" can mean two things on a purchase request.** Amazon Bedrock is a third-party platform, in the same group as Microsoft Foundry and Google Cloud Vertex AI. Claude Platform on AWS is a different offering that Anthropic operates, with same-day parity. Ask which one a request refers to before approving it.